Organizations whose members defaulted to or usually chose less intelligent models tended to see slightly higher spend when Anthropic tested automatic model selection in unified Claude. Added up across all the organizations, though, spend was about even. For that reason Auto, the model router in beta for Enterprise plan organizations, counts as roughly cost neutral overall, with results that differ from one organization to another.